**Which keys and scopes work for reading a plugin version?**

The Get Plugin Version endpoint of the Claude Plugins API (`GET /v1/organizations/plugins/{plugin_id}/versions/{version}`) accepts two kinds of credential. The first is an Admin API key that has either the `read:plugins` scope or the `read:org_audit` scope. The second is a Compliance Access Key with the `read:compliance_org_data` scope.

One condition applies to the second option: `read:compliance_org_data` is accepted only while the Compliance API is enabled. If the Compliance API is not enabled, use an Admin API key with one of its two accepted scopes. Whichever key you choose, the Plugins API is limited to Claude Enterprise organizations and excludes those with HIPAA readiness enabled.